# React Native Video Sessions in the Zoom Plugin

The Zoom plugin is a partner-built Claude plugin kept in Anthropic's knowledge-work-plugins repository on GitHub. It helps developers plan, build and debug Zoom integrations. Its general skill holds a set of use cases, and one of them, "React Native Video Sessions", describes a flow for building custom mobile video session products in React Native.

## Where the use case applies

Three conditions define its scope. The product needs a fully custom user experience, which means the Zoom Meeting UI is not what the developer wants. The targets are iOS and Android apps built with the `@zoom/react-native-videosdk` package. Finally, the app needs helper-based features such as chat, share, recording or transcription.

## Which skills it draws on

The use case lists a skill chain, an ordered list of the plugin skills to work through. For React Native video sessions the chain has two entries. The `video-sdk/react-native` skill comes first and `zoom-oauth` comes second.

## How the work is divided

A backend and a mobile app share the typical flow. The backend's job is to sign a short-lived Video SDK JWT (JSON Web Token). The app does the rest. It initializes the SDK provider and listeners, then joins the session with a tokenized config. While the session runs, the app drives the helper APIs and keeps its UI state based on events. At the end it leaves the session and cleans up its resources.